**Q: Alert and incident tools in the incident.io connector for Claude: what are the names?**

Four alert tools and two incident tools appear in the incident.io connector's Claude marketplace listing. The alert tools are:

- `alert_list`
- `alert_show`
- `alert_source_list`
- `alert_stats`

The incident tools are:

- `incident_create`
- `incident_list`

All four alert tools begin with `alert_`, and both incident tools begin with `incident_`. A separate tool named `ask_incident` is also listed, but it shares its `ask` prefix with `ask` and `ask_telemetry` instead. The listing gives these tools by name only, so the names are what it tells you about each one.